Two teachers run a coding club and share a Claude Code plugin with their students. One worries about changing plugins while his settings file is broken. The other wonders whether her README tells students how to install the plugin.

Claude Code 2.1.295 added help for both. When the settings file they write to does not load, four commands give a warning: `claude plugin install`, `enable`, `disable` and `marketplace add`.

For the README, she runs the validator:

```bash
claude plugin validate
```

If the plugin's README has no install line, the command prints the line to paste. This is advice only. It never changes the exit code, even with `--strict`, so a missing install line does not alter the result of a check built on that command.